Tomás has kept one Claude Code session open since morning while refactoring a billing service. A teammate mentions that a plugin they both use got a fix, yet his session still behaves the old way, and he doesn't want to quit in the middle of the work.

The plugin comes from a marketplace with auto-update turned on. For such marketplaces, Claude Code refreshes the listing after a session starts and updates the copies of the plugins on disk. To load those new versions into the session that is already running, Tomás types this command there:

```text
/reload-plugins
```

If he skips the command, the update isn't lost: the new plugin versions load by the next time he starts Claude Code.